**`client.organization.plugins.installation_settings` (Anthropic Python SDK)**

`client.organization.plugins.installation_settings` manages a plugin's installation settings per target. `update(target, *, plugin_id, **params)` POSTs to /v1/organizations/plugins/{plugin_id}/installation_settings/{target} and returns `PluginInstallationSetting`. `remove(target, *, plugin_id)` sends DELETE to that path and returns `DeletedPluginInstallationSetting`. `list(plugin_id, **params)` sends GET /v1/organizations/plugins/{plugin_id}/installation_settings and returns `SyncPageCursor[PluginInstallationSetting]`. In these Anthropic Python SDK signatures, `plugin_id` is keyword-only for update and remove.

```python
setting = client.organization.plugins.installation_settings.update(
    target, plugin_id=plugin_id, **params
)
```